# How to get a first Inference hooks verdict with Python

Claude Enterprise organizations that use Inference hooks need an AI security server, the HTTPS service that Anthropic calls for allow or deny verdicts. A server that allows everything is enough to prove the connection works.

**1. Write the server.** Save this as `server.py` and start it with `python server.py`. It uses only the Python standard library.

```python
from http.server import BaseHTTPRequestHandler, ThreadingHTTPServer


class VerdictHandler(BaseHTTPRequestHandler):
    protocol_version = "HTTP/1.1"  # keep the connection open between verdicts

    def do_POST(self):
        # Drain the body; transcripts can be megabytes.
        self.rfile.read(int(self.headers.get("Content-Length", 0)))
        verdict = b'{"action": "allow"}'
        self.send_response(200)
        self.send_header("Content-Type", "application/json")
        self.send_header("Content-Length", str(len(verdict)))
        self.end_headers()
        self.wfile.write(verdict)


ThreadingHTTPServer(("", 8000), VerdictHandler).serve_forever()
```

The handler reads the whole body even though it ignores the content. It then answers HTTP 200 with the JSON verdict `{"action": "allow"}`.

**2. Publish it.** The process listens on port 8000, so give it a public `https://` URL, for example by placing a TLS-terminating reverse proxy in front of it on a host you control. Tunnel services such as ngrok won't work for this step, because Anthropic's network policy blocks reverse-tunnel hosts. Use a domain of your own.

**3. Test it.** Ask your administrator to set the URL as the Inference hooks endpoint and run **Test connection**. The result reports the verdict your server sent back, which here is allow.

**4. Verify signatures before enforcing.** Nothing in `do_POST` checks who sent the request, so unsigned requests are accepted like any other. Add signature verification before you turn on enforcement.